**`page` in List Agent Versions (Amazon Bedrock)**

`page` is an optional query parameter of List Agent Versions (`GET /anthropic/v1/agents/{agent_id}/versions`), the beta Managed Agents endpoint of the Claude API on Amazon Bedrock that lists one agent's versions. Its value is a string holding an opaque pagination cursor. It is a token rather than a page number. The endpoint's response supplies the cursor for the following page in its `next_page` field.